**The `include_archived` query parameter**

`include_archived` is an optional boolean query parameter of List Environments (`GET /v1/environments`), a beta method of the Claude API. It decides whether archived environments appear in the response. Its default is false, so a request that omits it gets no archived environments. Setting it to true adds them to the list.

```bash
curl "https://api.anthropic.com/v1/environments?include_archived=true" \
    -H 'anthropic-version: 2026-10-21' \
    -H 'anthropic-beta: managed-agents-2026-04-01' \
    -H "Authorization: Bearer $ANTHROPIC_API_KEY"
```